Translators using a subtitle-localization tool need a nudge when the agent pauses for their approval. The notification reaches the server, but it holds only a type and an ID, and the developer is unsure what to send back.

For Claude Managed Agents webhooks (beta on the Claude API and Claude Platform on AWS, header `managed-agents-2026-04-01`), the routine is to parse the body, switch on `data.type`, fetch the resource by ID and acknowledge. In Python, with `event` as the parsed payload and `notify_user` as your own function:

```python
if event.data.type == "session.status_idled":
    session = client.beta.sessions.retrieve(event.data.id)
    notify_user(session)
return "", 204
```

Any `2xx` status acknowledges the delivery, so `204` works as well as `200`. Every other response counts against the endpoint. A `3xx` disables it immediately, since redirects are never followed, whereas other failures are retried.